The funding-digest skill in the partner-built S&P Global plugin (anthropics/financial-services repository) warns about defunct companies when assembling a deal flow digest. Its example is Convoy, which shut down in October 2023: the name still resolves in S&P Global's data, yet it will never show new activity. The skill's `references/sector-seeds.md` file flags companies of this kind, and it should be checked before a company is included.